**Manual setup of the Archil EDGAR demo**

The Archil EDGAR demo in anthropics/claude-quickstarts is set up by hand from `managed-agents/self-hosted-sandboxes/archil` with these commands:

```sh
pip install -r requirements.txt
ant apply .
cp .env.example .env
set -a; . ./.env; set +a
python seed.py
./start.sh
```

After copying `.env` and before loading it, fill in six variables: `ANTHROPIC_ENVIRONMENT_KEY` (from Console -> Environments -> Keys), `ARCHIL_API_KEY`, `ARCHIL_REGION`, `ARCHIL_DISK`, `ARCHIL_MOUNT_TOKEN` and `SEC_USER_AGENT`. In this sequence `ant apply .` creates the self-hosted environment and the agent, `seed.py` loads the EDGAR data sets onto the disk, and `start.sh` begins polling the environment.